"Migrations are append-only" is Anthropic's example of a constraint tied to particular files. An instruction may also be cross-cutting, or apply to a file found in several parts of a codebase though not in all of them, and there Anthropic prefers an alternative to a nested CLAUDE.md. For both situations in Claude Code, the advice is a path-scoped rule, meaning a rule with a `paths:` field in its frontmatter.